A marketing consultant's books are set up under one accounting method, and he does not know whether it is the right one for working out estimated taxes. The tax-season-organizer skill in Anthropic's small-business plugin has a rule for this in QuickBooks quarterly mode, where it pulls a Profit & Loss report from January 1 through the last completed quarter. If the user's QuickBooks is on cash basis, the skill uses that. If it is on accrual basis, the skill tells Claude to note this in the output. The reason is that the accountant should confirm which basis to use for estimated taxes. So if the consultant's books turn out to be on accrual, his output carries that note, and the choice of basis goes to his accountant.